**Q: PowerShell version of a Claude Code hook that blocks recursive deletes?**

Save this as `.claude/hooks/block-rm.ps1` and call it from a `PreToolUse` handler on Windows:

```powershell
$callInput = $null
try { $callInput = [Console]::In.ReadToEnd() | ConvertFrom-Json -ErrorAction Stop } catch {}
if ($null -eq $callInput) {
  '{"hookSpecificOutput": {"hookEventName": "PreToolUse", "permissionDecision": "deny", "permissionDecisionReason": "Hook could not read its input"}}'
  exit 0
}

$command = $callInput.tool_input.command

if ($command -match 'rm -rf|Remove-Item.*-Recurse') {
  @{
    hookSpecificOutput = @{
      hookEventName = "PreToolUse"
      permissionDecision = "deny"
      permissionDecisionReason = "Destructive command blocked by hook"
    }
  } | ConvertTo-Json
} else {
  exit 0
}
```

It parses the JSON from stdin and takes the command from `tool_input.command`. A command containing `rm -rf`, or `Remove-Item` followed by `-Recurse`, gets a deny decision built as a hashtable and converted with `ConvertTo-Json`. Anything else exits 0 with no decision, leaving the normal permission flow in charge.